**Capitalization in async tools code: TypeScript, Ruby, PHP and C#**

Spelling is where ports of async tools code tend to slip. The feature, part of the Claude Messages API, lets an application reply to a slow tool call with a `tool_result` marked as running and deliver the outcome later. It also needs the wait tool in `tools`. Each SDK writes these names in its own letter case.

Ruby is snake_case throughout, and uses ordinary hashes and strings:

```ruby
Anthropic::Client.new(max_retries: 10)
{type: "wait_20261101", name: "wait", max_wait_seconds: 600}
```

A running result in Ruby simply includes `status: "running"`.

TypeScript mixes two styles. Request fields keep their underscores, but the client option does not:

```typescript
const client = new Anthropic({ maxRetries: 10 });
const tools: Anthropic.ToolUnion[] = [
  { type: "wait_20261101", name: "wait", max_wait_seconds: 600 },
];
```

The running result is an `Anthropic.ToolResultBlockParam` that has `status: "running"`.

PHP uses camelCase for both numbers. The client is `new Client(requestOptions: ['maxRetries' => 10])`, and the wait tool is `WaitTool20261101::with(maxWaitSeconds: 600)`, from the class `Anthropic\Messages\WaitTool20261101`. The status is not a string literal: pass `status: Status::RUNNING` to `ToolResultBlockParam::with(...)`, importing `Anthropic\Messages\ToolResultBlockParam\Status`.

C# capitalizes every property and assigns it in an object initializer:

```csharp
AnthropicClient client = new() { MaxRetries = 10 };
// an element of the List<ToolUnion>:
new WaitTool20261101 { MaxWaitSeconds = 600 }
```

On a C# `ToolResultBlockParam`, the running state reads `Status = ToolResultBlockParamStatus.Running`.

The wait limit therefore appears as `max_wait_seconds` in Ruby and TypeScript, `maxWaitSeconds` in PHP and `MaxWaitSeconds` in C#.